**The word "command" in a server entry**

While setting up a local integration for Claude Code, Sergei, a QA engineer, finds a field named `command` in the server's configuration. He knows `/clear` and `/compact`, so he wonders whether he should invent a slash name to put there.

He should not. The entry describes a local stdio MCP server, a program that gives Claude tools, prompts, or resources over the Model Context Protocol. Claude Code runs such a server as a process, and it starts that process from the `command` and `args` fields of the configuration. The `command` field specifies the executable that Claude Code launches to start the server.

These fields have nothing to do with the commands typed as `/name` at the Claude Code prompt. Sergei should fill `command` with the server's executable.